`propagation` is an OpenTelemetry option of the Anthropic SDK that controls whether requests carry trace context and baggage headers. It is on by default and available in every SDK except C#. Setting it to false stops those headers, which is useful when HTTP client instrumentation already sends them, and the SDK keeps emitting spans. In Python:

```python
from anthropic import Anthropic

client = Anthropic(open_telemetry={"propagation": False})
```